**How to Create, Edit, Share, and Export a Claude Artifact**

An artifact is whatever Claude makes for you, whether that is a document, a deck, a dashboard, a design, an animation, or a small interactive tool. These steps follow one from the first request to a downloaded file.

1. **Start it.** Ask for the artifact in any conversation with Claude, or begin from the Artifacts tab. It opens beside your conversation.
2. **Change it.** You can edit on the canvas or on your phone. You can also leave a comment for Claude, or describe the change in the conversation.
3. **Bring in your team.** Share a link, which is private by default. Your teammates and Claude can then work with you on the same doc, deck, design, or dashboard.
4. **Come back to it.** Look in the Artifacts tab, where everything you have made is saved. An artifact stays available for you to reopen and edit.
5. **Download it.** Export to a common file type. The formats that Anthropic names include PowerPoint, Google Slides, PDF, MP4, and HTML, and there are more.
6. **Continue elsewhere.** Send visuals, slides, dashboards, and animations to the tools you already use and keep working there.

Steps 3, 5, and 6 are three different ways of passing work along. A link keeps people on the same artifact, a download produces a file, and sending moves the work into another tool.